An uploaded file can skip both the file check and the organization's file size limit when the uploader is a member whom a role exclusion leaves out of Inference hooks inspection. In Claude Enterprise, that means a member who is set to **Custom roles** and is assigned an excluded role. Leaving such a member out extends to files, even with the beta **Check files** setting turned on for the organization's AI security server.